**Where is the specific error code when archiving a Workspace fails in the Claude API?**

*My handler only looks at the HTTP status from the archive call. Is there something more precise to branch on?*

Yes. For the Claude API's Archive Workspace endpoint, `POST /v1/organizations/workspaces/{workspace_id}/archive`, the endpoint-specific codes are found in the response body, as the value of `error.details.error_code`. Two codes belong to this endpoint: `sandbox_egress_restricted`, which comes with HTTP status 403, and `storage_attached_during_archive`, which comes with HTTP status 409.

Those two are not the only possible failures. Like any method in the Claude API, Archive Workspace can also return the general HTTP errors. A sound handler reads `error.details.error_code` to recognize the two specific cases and keeps a fallback path for the general errors.